# Worked example: tracing one Smart Report from rename to deletion

A member of an organization is a delegate for Smart Reports, meaning the organization allowed that member to run reports on a limited scope. The delegate runs a report and later cleans it up. Three activities in the Compliance API feed (`GET /v1/compliance/activities`) share one `report_id`, of the form "insr_01HX...".

1. **`claude_insights_report_renamed`.** The delegate gives the report a new name. An organization admin doing the same would produce the same activity type, and `report_id` identifies the report either way.
2. **`claude_insights_report_archived`.** Archiving hides the report from the organization's default report list. An admin or the delegate who ran the report can do this.
3. **`claude_insights_report_deleted`.** The archived report is permanently deleted and its document is removed. This step also belongs to an admin or to the delegate who ran it.

The relevant fields of the third activity look like this:

```json
{
  "type": "claude_insights_report_deleted",
  "report_id": "insr_01HX...",
  "purge_confirmed": false
}
```

The optional boolean `purge_confirmed` reports whether the deletion also took the report off the organization's report list. False here means the document is gone but the list entry was not removed. That can happen when, for example, the report was unarchived at the same moment. The entry may keep showing until a later delete succeeds. Had the event been recorded before `purge_confirmed` existed, the field would not be set.

The delegate's actions in this example apply to a report that the delegate ran. On such a report the delegate can, like an admin, also change who it is shared with and submit feedback on it.